**Tools, resources and prompts in the Automox MCP server: a comparison**

The Automox MCP (Model Context Protocol) server, listed as a plugin in the Claude marketplace, offers Claude three different kinds of capability. They differ greatly in number.

| Kind | Count | What is included |
|---|---|---|
| MCP tools | 133 | Organized across 18 domains |
| MCP resources | 14 | Includes interactive MCP App UIs |
| Workflow prompts | 6 | Each has its own name |

**Tools.** The 133 tools are divided among 18 domains, or subject areas. The marketplace listing names ten of them: devices, policies, patches, groups, webhooks, worklets, vulnerability sync, audit, reports and Splashtop remote control. It adds "and more" for the rest.

**Resources.** Some of the 14 resources are interactive user interfaces, called MCP App UIs. Five purposes are named for them: compliance triage, patch-approval review, policy blast-radius review, remediation-apply review and RBAC (role-based access control) access certification. Three of the five are reviews, one is a triage and one is a certification.

**Prompts.** The smallest group is also the only one that the listing names in full. The six workflow prompts are:

- `audit_policy`
- `investigate_device`
- `onboard_group`
- `patch_tuesday`
- `security_posture`
- `triage_failure`

Several subjects turn up in all three groups. Policies, for instance, are a tool domain, the topic of the policy blast-radius review interface and the subject of the `audit_policy` prompt. Patches likewise have a tool domain, the patch-approval review interface and the `patch_tuesday` prompt.